**Browser support and missing features in the Claude for Google Workspace beta**

The Claude for Google Workspace beta, which adds a Claude sidebar to Google Docs, Sheets, and Slides, runs in Chrome, Edge, and Safari. Firefox is not supported in this beta: the sidebar loads there, but actions do not complete. Voice dictation is not available in the sidebar. "Work across apps", which hands a task between Excel, Word, and PowerPoint, is a Microsoft 365 feature and is not offered in Google Workspace.